Budgeting for the Claude Messages API's beta advisor tool means looking at two price lists. Most token generation is done by the executor, the faster model running the task, at its own rates, while each consultation is billed at the advisor model's rates. The setting that determines the second price is the required `model` string on the tool definition. It can't hold just any ID: the advisor must be validly paired with the executor. These Python SDK arguments for `client.beta.messages.create` show an accepted pair:

```python
request_args = {
    "model": "claude-sonnet-5",  # executor
    "betas": ["advisor-tool-2026-03-01"],
    "tools": [{"type": "advisor_20260301", "name": "advisor",
               "model": "claude-opus-5-6"}],  # advisor
}
```